**Q: Which events in Anthropic's Compliance API cover organization data exports? I want to follow one from kickoff to download.**

Three activity types in the feed at GET `/v1/compliance/activities` cover this. `org_data_export_started` is recorded when an organization data export was started, `org_data_export_completed` when it was completed, and `org_data_export_accessed` when the export file was accessed or downloaded. To see only these, filter with the `activity_types[]` query parameter:

```
GET /v1/compliance/activities?activity_types[]=org_data_export_started&activity_types[]=org_data_export_completed&activity_types[]=org_data_export_accessed
```

That filter cannot be combined with `exclude_activity_types[]`. A page can hold fewer than `limit` activities while `has_more` is `true`, so keep paging until `has_more` is `false`.